**What building blocks do I have for a rich message card in a Zoom chatbot?**

The Team Chat skill in the partner-built Zoom plugin, in Anthropic's knowledge-work-plugins repository, lists ten components for building interactive chatbot messages:

| Component | What it provides |
|---|---|
| `header` | Title and subtitle |
| `message` | Plain text |
| `fields` | Key-value pairs |
| `actions` | Buttons |
| `section` | Colored sidebar grouping |
| `attachments` | Images with links |
| `divider` | Horizontal line |
| `form_field` | Text input |
| `dropdown` | Select menu |
| `date_picker` | Date selection |

To collect input, look at `form_field`, `dropdown` and `date_picker`. For the complete component catalog, the skill refers readers to its Message Cards Reference at `references/message-cards.md`.